`extraKnownMarketplaces` is a Claude Code setting that registers additional plugin marketplaces by name. A marketplace listed there reaches people without any setup on their part: in a repository's settings it goes to those who open the repository, and in managed settings it goes to everyone those settings reach. Claude Code registers each listed marketplace that it doesn't already know. Entries in a repository's `.claude/settings.json` or `.claude/settings.local.json` take effect only after the workspace trust dialog for that folder is accepted.